Two cousins, one teaching school in Curitiba and one running a bakery in Guadalajara, both want Claude to answer questions from their own financial records. They wonder whether the same kinds of data can be linked in each country. With Belvo MCP, a connector in the Claude marketplace that lets Claude use a person's financial information, the coverage differs by country. In Brazil, it is available for bank accounts and INSS records. In Mexico, it is available for SAT and IMSS records. The teacher can therefore link a Brazilian bank account or INSS records, while the baker can link SAT or IMSS records. Belvo's listing names bank accounts for Brazil only, and Brazil and Mexico are the two countries it names.